**Worked example: a slow search from a phone**

Priya's company is on a Claude Team plan, and an Owner has set up enterprise search, the "Ask Your Org" project offered on Team and Enterprise plans. On the train she opens the project in Claude Mobile on Android. The project is fully functional there, as it is on iOS, in Claude Desktop and in the Claude web app, because it has the same availability as regular projects.

She types, "Find information about the product launch." Claude responds slowly. The possible causes are the time needed to search many large data sources, a network connectivity issue, or high load on the connected services.

Priya applies the three suggested fixes together: a narrower scope, a single tool and a more specific request. Her new message reads, "Search Slack for last week's discussions about the Q4 product launch." A focused request like this suits enterprise search, which is optimized for quick retrieval from the internal sources a user has connected and is best for everyday knowledge access.

That afternoon her manager asks for a thorough study of the market for the launch, drawing on both public and company material. Priya uses Claude's Research feature for this job. Research is built for deep, multi-step work on a specific topic, runs extensive web and internal data searches automatically, and is best for complex projects. She plans for it to take longer than her Slack lookup and possibly to use more messages.